A graduate student has Claude walking her through a setup on the lab workstation. The agent and environment are already created, and then Claude hands one step back to her. She wonders why.

She is following the NVIDIA OpenShell self-hosted sandbox quickstart for Claude Managed Agents, in anthropics/claude-quickstarts. Its `openshell-sandbox` setup skill tells Claude that adding the environment key is the one step it cannot do for the user. That key is what her machine's poller uses to claim sessions from the self-hosted environment, a work queue. The skill also says never to print the key and to have the user paste it in.

She does three things:

1. In the Console, she opens Environments, then `quickstart-self-hosted-sandbox-openshell-env`, then Keys, and mints a key.
2. She runs `cp .env.example .env`.
3. She uncomments `ANTHROPIC_ENVIRONMENT_KEY=` in `.env` and pastes the key after it.